**Top-level response of `GET /v1/organizations/analytics/cost_report`**

Get Cost Over Time, a legacy Claude API report for Claude Enterprise organizations with a `read:analytics` key, answers a successful request with HTTP 200 and a JSON object of five fields:

- `data`: the time buckets on this page, oldest first.
- `data_refreshed_at`: the timestamp of the newest data refresh the request reads, or null.
- `has_more`: whether another page exists.
- `next_page`: the cursor for that page, null when `has_more` is false.
- `organization_id`: the organization's ID.

New integrations should call `GET /v1/organizations/analytics/cost` instead.